Rain starts while a camper is chatting with a gear-rental shop's assistant, and the shop's backend wants Claude to begin recommending waterproof items. The developer has been pasting such operator notes into the customer's own message, and he wonders whether a cleaner route requires opting into a beta.

The Claude Messages API allows a `role: "system"` message in the middle of a conversation, and no beta header is needed for it. The condition is the model: mid-conversation system messages are allowed only on models that support them, so the developer confirms support for his model first. The opening message must still be `user`. In Python, the history looks like this:

```python
messages = [
    {"role": "user", "content": "What should I rent for Saturday?"},
    {"role": "assistant", "content": "A two-person tent and a stove."},
    {"role": "user", "content": "Anything else?"},
    {"role": "system", "content": "Rain is forecast. Suggest waterproof gear."},
]
```